cash-flow-snapshot, a skill in Anthropic's Small Business plugin, pulls settlement history from PayPal, Stripe and Square. Each record gives a transaction date, an amount and a settlement date. The skill then measures settlement lag, meaning the time from transaction date to payout date, and uses it to work out the average payment delay and the variance of that delay for each of these services.